**If Claude Tag read-only mode blocks something, is there always an API route?**

*I've assumed that whatever the UI refuses, our pipeline can do instead.*

That assumption has gaps. Some changes that Claude Tag read-only mode refuses have no endpoint in the Claude Tag API (beta, Claude Enterprise organizations only), and disconnecting a Slack workspace is one example. With the mode on, claude.ai refuses the person and your scripts have nothing to call.

For such changes, an organization owner has to turn read-only mode off in claude.ai. Be aware of what that opens up: the mode refuses nothing while it's off, so the other manual changes it normally blocks are possible too, and it stays that way until an owner turns it back on.